The last 14 days of campaign results are the window that one part of the Hermoso Ads Reporting plugin for Claude works from. Those results come from ad accounts that the user has connected, and they are turned into a view of what to test, fix, pause and scale, much as an analyst would read a paid-ads account. The component doing this is called `campaign-analyst`.